A sector specialist preparing a preview wonders whether to draw the company's sales by business line, and its standing against rivals, as graphics. The report template in S&P Global's earnings-preview-beta skill settles it: both figures are HTML tables, not charts.

The business segment revenue table has four columns: Segment | Latest Q Rev ($M) | % of Total | y/y Change. Its year-over-year change cells are colored with the `pos` and `neg` classes, green for positive and red for negative.

The competitor comparison table has seven columns: Ticker | Company | Mkt Cap ($B) | LTM P/E | NTM P/E | YTD % | 1-Yr %. The row for the subject company, the one the report previews, is highlighted with the `highlight-row` class, and the returns are color-coded with the same `pos` and `neg` classes.